**Which knob decides what appears in Claude's streamed thinking, and what's the default?**

*Experienced with the Messages API, new to thinking. Just want the options.*

The thinking display setting determines the text that `thinking_delta` events carry. It takes four values:

- `"omitted"`: no text.
- `"summarized"`: a summary of Claude's reasoning.
- `"updates"` (beta): only the progress updates that some models write between tool calls.
- `"titles"` (beta): short titles describing what Claude is working on.

On Claude 4.7 and later models and on Claude Mythos Preview, the default is `"omitted"`. With those models, the thinking deltas have no text until you pick a different value. A thinking block that holds reasoning still streams at least one empty `thinking_delta` and then its signature under that default.